Catching logic errors, regressions and security vulnerabilities across an entire codebase is the aim of automated pull request review in Anthropic's security offering. Anthropic frames it as a way to ship secure code within a CI/CD workflow. The tool it names for setting up these automated PR reviews is the Code Review skill.